A build engineer adds his team's plugin tests to the CI pipeline. On his laptop they run fine, but in the pipeline the step ends with exit code 1.

One cause to check is directory trust. `claude plugin eval` (Claude Code v2.1.269 or later) runs a plugin's test cases, and it asks `Trust this plugin directory?` before loading a directory that hasn't been trusted. When stdin or stdout isn't a terminal, or when the command runs under `--json`, Claude Code can't ask, so the command exits 1.

He needs one of the conditions that skip the prompt. The directory can already be trusted, the target can be the name of an installed plugin or a skills-directory plugin, or the command can include `--trust-plugin`. That flag is only for a plugin he would run on his own machine, which his team's own plugin is.